Which set of steps should you follow to give a workspace its own encryption key in Terraform? A natural guess is to pick by the service that stores the key, but that is the wrong signal. With the Anthropic Terraform provider, look at the platform your provider block uses, whether that is the Claude API, Claude Platform on AWS, or Claude Models on Google Cloud (Anthropic managed). Whichever it is, grant Anthropic access to the key first. The attachment is permanent, with no later detaching or replacing.